**Are the Claude Agent SDK and Claude Managed Agents two names for the same thing?**

*Both seem to say I won't need to write my own agent loop, so I've been treating them as interchangeable.*

They are separate paths for building with Claude, though you've spotted what they share: neither one requires you to write the agent loop, as you would with the Messages API. The difference is where the loop runs. The Claude Agent SDK gives you the loop and tool execution inside a process that you operate. Claude Managed Agents moves that to Anthropic, which hosts the loop, tool execution, and runtime. Pick the Agent SDK if you want to operate the process yourself, and Managed Agents if you want Anthropic to host it.